**Image formats accepted by the Anthropic Messages API**

Four image types are accepted by the Anthropic Messages API: `image/jpeg`, `image/png`, `image/gif` and `image/webp`. A Model Context Protocol (MCP) client that passes images from a tool result on to Claude can check each image's type against those four. The Python client in the tutorial "Build an MCP client" makes that check when it converts tool results, and it keeps the four values in one constant named `SUPPORTED_IMAGE_TYPES`.